Proof that a team examined a regulation can be useful later, so a gap analysis ending in "no gaps, we're compliant" still gets written up. The write-up is a markdown document carrying a date, and its remediation plan table doubles as a tracker whose status entries change as items are closed. This is how output is handled by reg-gap-analysis, a skill in the privacy-legal plugin of Anthropic's claude-for-legal GitHub repository.